**Letting a second model pick the tools in an MCP host**

A Model Context Protocol (MCP) host with many tools can hand the choice of tools for a task to a secondary model, often a small, fast one like Claude Haiku or Gemini Flash. Results are usually very good. The trade-off is cost, which can exceed that of keyword matching or embedding retrieval. Among the search strategies for progressive discovery, where the model finds tools through a `search_tools` meta-tool, this option is called subagent-based discovery.